For stretch OKRs, the target is 70% completion. That figure belongs to a view of goal setting in which Objectives and Key Results are ambitious yet still achievable, and in which discomfort is expected. Feeling sure of hitting all of them is treated as a sign that the bar was set too low. This guidance is one of the OKR best practices in the metrics-review skill, found in Anthropic's product-management plugin.